Agendas and minutes are required for Model Context Protocol (MCP) group meetings by the Conduct of Meetings part of the Antitrust Policy, which governs each meeting alongside the Code of Conduct. A group therefore prepares a public agenda containing a link to Project Policies, and it has 48 hours to publish the notes. Both belong in one thread: the notes must go to the discussion where the agenda or its link should already appear ahead of the meeting, a GitHub Discussion in the Meeting Notes category.